**Unprompted reads that go as far as a common credential allows**

Read-only MCP tools that run without a prompt in Claude Desktop on 3P (from version 20.3155.0) can reach whatever their credential permits, without the user approving the call. To make Claude ask first, an administrator acts before devices update: either mark the tools `"ask"` under `toolPolicy`, or set `mcpPersistentAlwaysAllowEnabled` to `false`, bearing in mind that the second option leaves Auto mode and bypass permissions mode unprompted. The configuration that raises this concern is a key shared among users, stored in the `headers` of a `managedMcpServers` entry.